A quoted pricing multiplier for the Claude API, such as a prompt cache write rate or the batch discount, is a snapshot from the time it was written down. It may no longer match current pricing. The Pricing page is where to confirm it, and that check comes before calculating any savings ceiling, the upper estimate of what a cost lever could remove from the bill.